Before moving a museum's visitor guide from the Claude API to Claude Platform on AWS, its lead developer wants to know whether the code that handles answers stopped mid-stream will still apply. The guide streams replies to visitors and also runs a background agent that drafts exhibit notes.

These stops are streaming refusals, which occur when safety classifiers end a response for a possible policy violation. The two platforms offer the same support:

| API | Status | Models |
| --- | --- | --- |
| Messages API | Available | All models |
| Managed Agents | Beta | All models |

The visitor chat on the Messages API keeps checking for `stop_reason` `"refusal"` at the end of each stream. The drafting agent on Managed Agents keeps checking `stop_reason.type` and `stop_details.type` on `session.status_idle`, and the plan should record that this part is in beta on both platforms.